**"allow any website" in Claude Science**

"allow any website" is a request you give Claude in a Claude Science chat. It opens HTTPS sites for that chat's sandboxed code on a machine you connected, so you don't have to name each site. With it on, code can send any file it can read to any site, and it can reach some of your organization's internal sites. If the machine's admin limits sites, or Claude Science uses your organization's proxy, ask for permitted sites one at a time instead.